**Finding what Claude remembers without leaving the editor**

Hana, a data analyst, uses Claude Code inside VS Code. Claude keeps applying a naming preference she mentioned weeks ago, and she wants to see where it is recorded. She also wants to edit her project's standing guidance without hunting through folders for the right file.

The Customize menu has entries for both needs. In Claude Code 2.1.274 (September 17, 2026), the VS Code extension added Memory and Instructions to that menu.

Memory shows three things: the auto-memory toggles, the saved memories and the memory folders. Hana opens it to look for the naming preference among the saved memories and to check how auto-memory is set.

Instructions edits the CLAUDE.md files, which hold written instructions for Claude. She picks that entry when she wants to add or reword a rule herself.